An engineer designing a product for regulated customers can't decide whether to send every task to one AI model or to use several. Bluenote, a builder of life sciences agents, offers one example in Anthropic's case study. It uses model orchestration, meaning several models are available and each task is directed to one of them. CTO and Founder Katsuya Noguchi put it this way: "We support a suite of foundation models behind the scenes and use smart routing to pick the best model for each task." Within that setup, one category has a standing choice. "Claude is our default for high-stakes regulatory and compliance documentation," Noguchi said. Claude is also Bluenote's default model for scientific, technical reports.